# Division of Labor: Who Executes What When Claude Reads the Web

Tools on Claude Platform differ in who carries out the call. A server tool is executed by the API. A client tool is executed by the developer's application, which reports the outcome back in a `tool_result` block. Two tools for reading the web fall on opposite sides of this line.

The web fetch tool is a server tool. While a request is being handled, the API retrieves the content at the URL and inserts it into the conversation, and the application has nothing to run or return. A webpage arrives as its full text. A PDF arrives as base64-encoded data and is processed in the same way as a PDF document attached directly. Websites that are dynamically rendered with JavaScript are currently unsupported.

The browser use tool is a client tool. The application drives a real browser and hands page text or screenshots to Claude as tool results. It is the tool to consider when a page requires JavaScript rendering, clicking or filling in forms.

The two kinds of execution interact when Claude calls web fetch and a client tool in the same group of parallel tool calls. In that case the API returns a response with `stop_reason: "tool_use"` while the fetch is still waiting to run. The application executes its own tool and sends the `tool_result` blocks, and the API then performs the fetch. The responsibility for fetching stays with the API, and only the moment of retrieval moves.